A developer at a translation agency runs several services on one shared server, and many of them keep a folder called `data`. She has stopped the containers that linked Claude to the terminology database, and the Owner has archived the connection. Her plan is to change into a folder and type a short delete command, though a wrong working directory would wipe another service's files.

For a Docker Compose install of a Claude Enterprise MCP tunnel, the stored credentials are deleted by removing the install's `data/` directory. The command uses the full path to protect other directories with that name:

```bash
sudo rm -r /path/to/mcp-tunnel/data
```

She replaces the placeholder with the real path of the install's deployment directory. Deleting the credentials keeps a new install from using the old certificate authority (CA) again, and the step is repeated on every install.